An OAuth client secret or an MCP server token that a Claude Enterprise organization sends to Anthropic isn't shielded on the way by the MCP tunnel's TLS session. Neither are the tool arguments and results passing between a member's app and Anthropic, because that session covers just the Anthropic-to-proxy hop. The system able to read these credentials and this tool data is Anthropic's content delivery network (CDN).